`installedAt`, `lastUpdated`, `projectPath`, and `projectEnabled` are conditional fields in Claude Code's `claude plugin list --json` output. The first two are ISO timestamps of the install and of the last update, given for marketplace installs only. `projectPath` names the project an install belongs to and appears only at `project` and `local` scope. `projectEnabled` is a boolean for marketplace installs that says whether the project's shared `.claude/settings.json` turns the plugin on; it requires v2.1.285 or later.

```bash
claude plugin list --json
```